**Q: SingleStore plugin for Claude Code: which host does it connect to?**

It connects to `mcp.singlestore.com`. The plugin, which SingleStore makes and lists in the Claude plugin marketplace, includes a connector named Singlestore, and that address is the one the connector reaches. The "mcp" in the hostname stands for Model Context Protocol, the standard Claude Code uses to talk to outside tools and data, and the plugin describes its MCP connection as hosted. The plugin's `/singlestore-setup` command connects to SingleStore via the hosted MCP and verifies OAuth sign-in.